Setting the address, configuring the proxy, and continuing the deployment make up the whole job for some Claude Enterprise MCP tunnel installs that send their connections to Anthropic through a network's HTTP forward proxy. That short list holds under one condition. Before relying on it, confirm how the proxy treats encrypted traffic, because it describes only a forward proxy that doesn't intercept TLS.